**Does Claude still have to take over my Chrome when it does web stuff in Cowork?**

No. Anthropic's changelog entry "Claude gets its own browser in Cowork" announced that Cowork has a built-in browser. With it, Claude can handle the web part of a task without borrowing your Chrome browser. The entry names checking pages and filling forms as things Claude can do there. The entry lists the product as Claude and the surface as Desktop, so the built-in browser is a feature of Cowork in the Claude desktop app.